**How do I figure out which Claude Enterprise decisions will be tricky at my company in particular?**

Use the intake questionnaire, an interactive widget in Claude Academy's course on deploying Claude Enterprise. It asks about four things: your company's shape, your directory, your regulated work and your mandate. From your answers it flags which of the five rollout decisions (Structure & Identity, Access, Governance, Spend, Visibility) need extra attention, and it gives the reason for each flag.

The decisions appear in the order they have to be made. Run the intake after naming an owner for each decision and before making any of them. You can copy the result into the course's work-along companion, a rollout plan you fill in as you go.